**Q: My Python agent makes tool calls for hours and eventually overflows Claude's context window. Is the 200k limit a hard stop?**

Not necessarily. The Claude Agent Python SDK offers automatic context compaction through the `compaction_control` parameter (Anthropic SDK 0.74.1 or later, Python 3.11 or higher). The SDK monitors token usage, and once a configurable threshold is exceeded, it asks the model for a summary, clears the history and resumes with only that summary. This lets a long-running agentic workflow continue beyond the typical 200k token limit.

The Claude Cookbook tutorial "Automatic context compaction," published November 24, 2025, covers this SDK-based approach for older models or for summarizing with a different, cheaper model. For Opus 4.6 it recommends server-side compaction instead, which needs no SDK-level configuration.